**Q: Okay, my MCP server is running on my laptop at port 3000 and I'd love to click around and try the tools by hand before deploying anything. What can I use?**

Use the MCP Inspector, the testing tool that the `build-mcp-server` skill in the mcp-server-dev plugin points to. It connects to any MCP transport and lets you try tools interactively. Start it with:

```bash
npx @modelcontextprotocol/inspector
```

The command opens a UI on localhost:6274. To test a local remote-HTTP server such as the skill's scaffold, select "Streamable HTTP", paste `http://localhost:3000/mcp` as the address and click Connect. Two ports are involved: 6274 belongs to the Inspector's interface, and 3000 belongs to your server.